**Gaps in the Zoho Books connector and how the close works around them**

According to the Zoho Books reference of the month-end-prep skill in Anthropic's Small Business plugin, the connector lacks bills, vendor payments, journals, bank transactions or a bank feed, and all reports (P&L, cash flow, aging). The table compares three practical consequences with what the skill tells Claude to use instead.

| What cannot be read | What Claude uses | Limit or condition |
|---|---|---|
| A P&L, when the owner cannot export one | Summed `total` from `list_invoices` (`date_start`/`date_end`, `response_option=3`) minus `list_expenses` for the same range | Labelled "invoiced minus recorded, not a P&L" everywhere it appears |
| Individual uncategorised bank lines | The count and the account, passed to the owner | The owner categorises them in Zoho Books (Banking → account → Uncategorized) before the close advances |
| A processor payout as a ledger line | `list_customer_payments` for the month and the invoice field `payment_options.payment_gateways` | These support the settlement match; they are not bank transactions |

The two settlement inputs answer different questions. `list_customer_payments` returns payments recorded against invoices, each with `payment_mode` and `reference_number`, and a payout that was entered as a customer payment shows up there. The gateway field names the gateways, such as Stripe or PayPal, that an invoice was set up to accept, which tells Claude whose settlement to expect for that invoice.

The skill also requires disclosure. Claude states in the close packet what the connector holds and does not hold, because the accountant reading it needs to know which parts were read from the connector and which came from an export.